**Before I commit to MCP Apps, how worried should I be about breaking changes and abandoned tooling?**

The MCP Apps Working Group addresses both in its success criteria. On stability, breaking changes are to be rare, documented, and preceded by an appropriate deprecation and migration path. On upkeep, the extension specification, SDK, reference host, and examples are to be actively maintained, with responsive triage of specification and SDK issues.

Breaking changes are therefore not ruled out. Under the group's decision rights, a breaking or fundamental spec change needs working group consensus, then Core Maintainer approval plus wider review. MCP Apps is the official extension for interactive user interfaces over the Model Context Protocol, and its SDK is `@modelcontextprotocol/ext-apps`.